**An outside collaborator and a refusal to answer**

Gareth runs events for a software company. He opens a Slack message with his assistant, an outside caterer who has guest access to the workspace, and Claude. When he mentions `@Claude` to draft a headcount summary, the reply is:

```text
Claude doesn't respond in channels that include guests.
```

The wording mentions channels, but Claude Tag gives this reply in a group DM too. A group DM is a Slack direct message among several people. The reply means that the group DM includes a Slack guest and that the admin's guest setting keeps Claude from replying.

Gareth can start a new group DM without the caterer, adding his assistant and Claude, and ask there. If the caterer needs to be part of the conversation, he can ask his admin about the guest setting.